**Running Claude Desktop through a chosen provider**

Some organizations run Claude through a provider they select themselves, for instance Amazon Bedrock. Anthropic's name for using the desktop app this way is Claude Desktop on third-party, written in short as 3P. The term appeared in the changelog post of December 12, 2026, which set apart a group of admin options for organizations using this arrangement.